**Recovering a session once, not on every request**

After the Claude API rejects a request because earlier history changed under a thinking block, recovery belongs at the session level. Sending the same body again is a mistake, and so is patching each request separately. Make a single retry that adds the `thinking-binding-controls-2026-08-01` beta, then persist the decision alongside the session data so it survives a process restart and applies to every following call. The value to retry with and persist is `prefix_mismatch_behavior: "drop_block"`, under `thinking.block_binding`.